**Walkthrough: following 163 thinking tokens into the next turn**

A Claude API response from a request with thinking (Claude's reasoning before it answers) reports this usage:

```json
{
  "usage": {
    "input_tokens": 64,
    "output_tokens": 505,
    "output_tokens_details": {
      "thinking_tokens": 163
    }
  }
}
```

**Step 1: this response.** All 505 output tokens are billed, and 163 of them went to thinking. The reasoning travels in a thinking block. Blocks of this kind have summaries and signatures. The 163 measures the full thinking, so a visible summary won't line up with it.

**Step 2: the next request.** Whether the block remains in the context depends on the model, because Claude models keep different sets of blocks from previous turns. If it stays, it is charged as input at the length of the full thinking, not of the summary. If the API strips or drops it, nothing is billed for it.

**Step 3: the context window.** Price isn't the only consequence. Thinking counts against the context window, so it belongs in any estimate of how long a conversation can grow.

**Step 4: the cache.** Prompt caching bills earlier turns, thinking included, at the cache read rate, which differs by model. That holds only while the cache matches, and some things invalidate it. Leave the thinking settings unchanged between requests to keep it matching.

**Step 5: the trade.** Thinking block clearing removes blocks from earlier turns. In exchange, Claude loses that reasoning, and the cache misses from the first cleared block.